A travel server whose booking tool should come after its two search tools, and whose search results last 10 minutes, can describe both points to the model in ordinary sentences. Under Model Context Protocol (MCP) version 2026-07-28, that text is a single string, the value of `instructions` in the result of `server/discover`:

```json
{"instructions": "Call searchFlights and searchHotels before bookVacation. Search results expire after 10 minutes."}
```

Such text only informs. Since the model might miss or ignore it, enforcement of permissions and limits stays in the server's code.